Claude Opus models listed for programmatic tool calling are Opus 5.6, Opus 5.5, Opus 5, Opus 4.8, Opus 4.7, Opus 4.6, and Opus 4.5. With this Messages API feature, the model writes code that calls your tools inside a code execution container. Every one of the seven is listed on the Claude API, Claude Platform on AWS, Claude Models on Google Cloud (Anthropic managed), and Microsoft Foundry (hosted on Anthropic). No Opus version below 4.5 appears.